**Q: Ever since a coworker turned on group mappings in our Claude Enterprise SCIM setup, I can't change anyone's role by hand. Did something break?**

Nothing broke; this is how group mappings work. In a Claude Enterprise organization with SCIM provisioning, enabling group mappings triggers a sync that updates the full list of members and groups. From then on, the mapping enforces roles and seat tiers for both new and existing members, and they can't be overridden manually.

To change what people get, adjust the mapping, save it, and click "Sync" so that roles and seat tiers are recomputed for existing members. Manual assignment of roles and seat tiers comes back only if you disable group mappings.